**`image_index` in the Claude Cookbook zoom tool**

`image_index` is the parameter that lets the Claude Cookbook's Python `zoom` tool work with several images. It selects which image to crop and magnify: 0 is the first image, 1 is the second, and the default is 0. When the index is out of range, the tool returns a text block with an error message instead of a crop.

```python
if not 0 <= image_index < len(originals):
    return [{"type": "text", "text": f"Error: image_index {image_index} is out of range"}]
```

In this check, `originals` is the list of full-resolution images that the tool crops from.